**Q: What files are in `ZoomVideoSDK.WPF`?**

The Zoom plugin's UI Integration Guide for Zoom Video SDK Windows lists four files for this project, which is the C# WPF app in the `videosdk-windows-dotnet-desktop-framework-quickstart` sample:

- `ZoomSDKInterop.cs` is the WPF-specific interop layer. It works with `BitmapSource`, the image type that WPF uses for video frames.
- `MainWindow.xaml` holds the XAML layout.
- `MainWindow.xaml.cs` is the code-behind, and it uses the `Dispatcher`, WPF's mechanism for getting onto the UI thread.
- `App.xaml` is the application entry.

The C++/CLI bridge files are not among them, because they sit in the separate `ZoomVideoSDK.Wrapper` project.